Every time someone at a solar-installation company wants to try the quoting assistant with one small change, they clone it. The account now holds a dozen near-duplicates made for one-off experiments.

Managed Agents on Claude Platform has a form of the session `agent` parameter for this: `agent_with_overrides`. It replaces parts of an agent's configuration for a single session, which suits trying a different model or granting an extra tool without versioning the agent. The object takes `id`, an optional `version` (omitted means latest), and any of `model`, `system`, `tools`, `mcp_servers` and `skills`. In Python:

```python
session = client.beta.sessions.create(
    agent={
        "type": "agent_with_overrides",
        "id": agent.id,
        "model": "claude-opus-5-6",
    },
    environment_id=environment_id,
)
```

The stored agent is left unmodified. A supplied value replaces the agent's value in full, so granting an extra tool means listing every tool the session should have.